Getting the Ruby SDK to retry refused Claude requests on another model takes one step at client creation and one step per call. This beta setup is meant for providers that lack server-side fallback support, so the requests omit `fallbacks`. At creation, wrap the fallback model, written as that provider's model ID inside an array of hashes, in `Anthropic::BetaRefusalFallbackMiddleware`:

```ruby
retry_on_refusal = Anthropic::BetaRefusalFallbackMiddleware.new([{model: fallback_model_id}])
client = Anthropic::Client.new(middleware: [retry_on_refusal])
```

Per call, hand the conversation's `Anthropic::BetaFallbackState` object to each `client.beta.messages` request with `request_options: {fallback_state: state}`.